An empty constructor call is enough to configure a Claude API client in the Anthropic C# SDK when the values are already in the environment:

```csharp
using Anthropic;

// Reads its settings from environment variables
AnthropicClient client = new();
```

Three properties get filled this way. The base URL (`BaseUrl`) comes from `ANTHROPIC_BASE_URL`, the access token (`AuthToken`) comes from `ANTHROPIC_AUTH_TOKEN`, and the API key (`ApiKey`) comes from `ANTHROPIC_API_KEY`.